**An audiobook script ends with no way to pick it back up**

A small publisher turns novels into narrated scripts using Claude Opus 5.5 on Claude Models on Google Cloud (Anthropic managed). The longest jobs sometimes die around thirty minutes in. The developer expected an hour of working time, plus something to continue from.

She has enabled Resumable Messages, a beta feature (header `resumption-2026-10-08`) in which a stopped turn can return a resumption token that a later request sends to carry on. The server timeout, meaning how long the API works on one request, defaults to 60 minutes. This platform, however, can end a request after 30 minutes. That comes before the default timeout, and a request that ends this way has no resumption token.

Setting the top-level `server_timeout_minutes` field between 15 and 29 lets the turn pause before that point.